Going through her card statement, a dog-grooming salon owner finds a monthly charge from an automation service that nobody warned her about. It traces back to the link between her booking tool and her assistant, and she is annoyed with whoever set it up.

The build-connector skill in Anthropic's Small Business plugin lists this outcome as a gotcha called a surprise Zapier bill. The skill has Claude build connections through Zapier, and it notes that Zapier bills per task. In the skill's words, "An owner who discovers a USD 70 monthly charge blames the integration, and they are right to."

To prevent it, the skill has Claude raise cost beforehand. Its good example tells the owner roughly how many tasks a day the connection will run at their volume and which Zapier price tier that falls into.